`review-responses/CASE_ID.json` is the file that answers a Safety Case, a report of possible misuse, under Enterprise Frontier Safeguards (EFS) on Amazon Bedrock. It may contain only six fields: `schema_version`, `case_id`, `submitted_at`, `determination`, `policy_categories` and `verdicts`. A response with any other field is dropped. This example reports that no violation was found:

```json
{
  "schema_version": 1,
  "case_id": "<id from the Case file>",
  "submitted_at": "2026-12-17T19:12:40Z",
  "determination": "no_violation",
  "policy_categories": [],
  "verdicts": []
}
```